Some MCP servers sit behind a load balancer that uses cookie affinity to route traffic. For such a server, reached over Streamable HTTP or SSE, the MCP Inspector can hold cookies in memory while the connection lasts. Nothing goes to disk, no other origin receives them, and they do not carry over to a later connection. The behavior is off by default and is enabled per server with `"cookieJar": true` in the Inspector's catalog entry.